**Which billing objects can the Airwallex plugin for Claude create?**

The Airwallex listing in the Claude marketplace names seven tools for creating billing objects, one each for coupons, customers, invoices, meters, prices, products and subscriptions:

```
create_billing_coupon
create_billing_customer
create_billing_invoice
create_billing_meter
create_billing_price
create_billing_product
create_billing_subscription
```

All seven share the `create_billing_` prefix, followed by the name of the object. The Airwallex listing gives these tools by name, without parameters or descriptions.